**Q: When Claude runs something like `curl` in a Claude Code cloud session, does the request go straight out to the internet?**

That depends on who hosts the environment. In an Anthropic-hosted environment, the session runs behind an HTTP/HTTPS network proxy called the security proxy, and outbound internet traffic from the session's VM passes through it. The proxy exists for security and abuse prevention, and it provides:

- Protection against malicious requests
- Rate limiting and abuse prevention

If your organization routes the session to a self-hosted environment, which runs on your own runners, outbound traffic leaves through your own network boundary instead.